Before pointing an existing integration at Claude Sonnet 5, search its Claude API request code for sampling settings. Earlier Sonnet-class models did not have the constraint that Claude Sonnet 5 introduces, where such a setting gets the request rejected with status 400. Deleting only one field does not fix a call that still carries another. The fields to strip out are `top_k`, `top_p`, and `temperature`.